Claude API latency shifts with traffic load and the hour of the day, so yesterday's timing and today's timing can differ even when nothing in the application changed. Setting a new measurement against an older one would mix that drift with the effect of the change. The fair test times both versions, existing and modified, side by side on identical tasks from a single client. In `/claude-api latency-optimize`, the claude-api skill's latency workflow, this fixed rule is called comparing within one run.